Refusals sometimes leave users of a malware-analysis study app with no answer, and its developer is sketching a two-call workaround. First he checks whether the platform can handle the retry for his model and his cloud.

Server-side fallback retries a refused request on another model and returns one response. It is a beta feature, with the header `server-side-fallback-2026-07-01`, and it is in beta on two platforms: the Claude API and Claude Models on Google Cloud (Anthropic managed). The supported models are:

- `claude-fable-5`, `claude-fable-5-1`, `claude-fable-5-2`
- `claude-mythos-5-1`, `claude-mythos-5-2`
- `claude-opus-5`, `claude-opus-5-5`, `claude-opus-5-6`
- `claude-sonnet-5-5`, `claude-sonnet-5-6`

His app calls `claude-opus-5-6` on the Claude API, so both the model and the platform qualify. He can use the beta header and the `fallbacks` field instead of writing the second call. The feature has no extra charge, and each billable attempt is priced at the rates of the model that ran it.